After a successful POST to `/v1/organizations/webhooks/{webhook_endpoint_id}/regenerate_signing_secret` in the Claude API, a beta call that needs `anthropic-beta: webhooks-2026-10-07`, deliveries for that organization webhook endpoint are signed with a new secret. The 200 response body carries it in one string field, shaped as `{"signing_secret": "signing_secret"}`, and this is the only response that reveals it. The type of that body is `BetaOrganizationWebhookEndpointSigningSecret`.